A developer building an expense-tracking app lets users upload receipt photos for an agent to read. He plans a gallery screen that fetches each original photo back from the self-hosted Claude Managed Agents server, so that the app needs no image storage of its own.

The plan won't work. With the Files API, in preview on self-hosted servers, clients can upload files, list them, read their metadata, and delete them, but they can't download an upload. A screen that lists receipts and offers a delete button is possible. Showing the originals requires the app to retain its own copies.

Getting the agent to see a receipt is supported. When a message uses the uploaded file in an `image` block, or in a `document` block for something like an invoice, the server includes that file in the session's model requests.